An office manager at an architecture firm has a developer automating permit submissions, and the city's web form has a button for attaching drawings. The developer asks how an automated browser puts two PDFs into that slot.

The `file_upload` action in the Claude API's beta browser toolset covers this. It sets a file-input element's value to one or more files, and it appears as a `BetaBrowserFileUploadToolUseBlock` whose input is `BetaBrowserFileUploadInput`. Two rules apply. The target must be an element reference from an earlier `read_page` or `find` result. At least one of `paths` or `document_ids` is required.

`paths` lists files on the browser executor's filesystem. `document_ids` refers to files the harness has staged, for deployments where the executor cannot read the caller's filesystem.

```json
{
  "target": { "type": "ref", "ref": "ref_7" },
  "paths": ["site_plan.pdf", "elevations.pdf"]
}
```